Two `case` branches are enough for a Python script to show what Claude Opus 5.6 is working on and then its answer: one prints `event.thinking`, the other prints `event.text`.

```python
client = anthropic.Anthropic()

with client.beta.messages.stream(
    model="claude-opus-5-6",
    max_tokens=16000,
    betas=["thinking-display-titles-2026-12-01"],
    thinking={"type": "adaptive", "display": "titles"},
    messages=[{"role": "user", "content": "Outline a schedule for a three-day conference."}],
) as stream:
    for event in stream:
        match event.type:
            case "thinking":
                print(event.thinking, end="", flush=True)
            case "text":
                print(event.text, end="", flush=True)
```

The lines printed by the first branch are thinking titles, a beta Claude Messages API feature. The call goes through `client.beta.messages.stream` in the Anthropic Python SDK, and dropping the `betas` entry causes a 400 error.